Claude, as Anthropic presents it to university faculty, helps build richer course materials faster. Anthropic says the work starts from the faculty member's own expertise rather than a blank page. The company names three uses: drafting syllabi, designing assignments that require original thinking, and working through where students are likely to get stuck before the instructor is in the room with them.